A medical writer watching a trial forecast start up notices that Claude isn't searching online during setup, and she assumes something is broken. Nothing is. In Anthropic's Clinical Trial Forecast skill, the scoping step, driven by the forecast_scope.md prompt, has no web access on purpose. Claude is told to use only the input files (the request in question.md, the trial's registry record and any background notes) together with what a specialist already knows. The prompt also says, "Do not narrow early." Gathering more evidence is the job of later steps, which widen it from the run's files and, when the person allowed them, from outside sources. If she didn't allow outside sources, the later steps work from the files in the run.